The DPA Review Checklist in the compliance-check skill of Anthropic's legal plugin is used when reviewing a Data Processing Agreement or Data Processing Addendum (DPA). It opens with five required elements under GDPR Article 28: the subject matter and duration (a clearly defined scope and term), the nature and purpose of processing, the type of personal data, the categories of data subjects (whose data is processed), and the controller's obligations and rights, meaning its instructions and oversight rights. The skill does not provide legal advice.